**I had Claude Tag post an update to another channel and people are replying under it. Does Claude see those replies? Where does it answer?**

That depends on where you made the request. If you asked from a Slack channel, Claude follows the thread that it posted into, so replies there reach the session you asked in. Claude reads them and responds in your original conversation, not in the other thread. Replies don't get through while the conversation where you asked includes guests or is shared with another organization.

If you asked from a one-to-one DM, replies under the post never reach that DM. To follow up, reply in the DM yourself.